The parallel subagent pattern on the Claude Messages API gives every subagent its own request, with a separate `messages` array and a short system prompt. The orchestrator, meaning the main agent, gets the answers joined into one user turn and decides from them. In this Python sketch, `reply` is a helper that sends the conversation, appends the response and returns the seconds taken, and `text` returns the last reply's text. `SUBAGENT` holds the subagent's model settings.

```python
def subagent(question):
    messages = [{"role": "user", "content": f"{CLAIM}\n\n{question} {ONE_LINE}"}]
    return reply(SUBAGENT, "You are a claims assistant.", messages), text(messages)

with ThreadPoolExecutor(max_workers=len(QUESTIONS)) as pool:
    found = list(pool.map(subagent, QUESTIONS))
findings = "\n".join(f"{q}\n{answer}" for q, (_, answer) in zip(QUESTIONS, found, strict=True))
messages = [{"role": "user", "content": f"{CLAIM}\n\nSubagents' findings:\n{findings}"}]
```